**Q: I'd love to catch failures before pushing. What setup do I need to run the validate-plugins checks on my own machine?**

To run the `validate-plugins` action from anthropics/claude-plugins-community locally, export five environment variables and create the temp directory:

```bash
export ACTION_PATH=.github/actions/validate-plugins
export VALIDATE_TMP=/tmp/validate-plugins
export BASE_REF=origin/main
export MARKETPLACE_PATH=.claude-plugin/marketplace.json
export ALLOWED_HOSTS="github.com gitlab.com bitbucket.org"
mkdir -p "$VALIDATE_TMP"
```

`ACTION_PATH` points at the action's folder, `MARKETPLACE_PATH` points at the Claude plugin marketplace file, `BASE_REF` is set to `origin/main`, and `ALLOWED_HOSTS` lists the three permitted clone hosts. With that done, run the action's scripts with bash from `$ACTION_PATH/scripts/`, starting with `bash $ACTION_PATH/scripts/00-detect-changes.sh` and ending with `bash $ACTION_PATH/scripts/90-report.sh`.